**Why Claude Code on a cloud provider still calls `api.anthropic.com`**

A team running Claude Code through Microsoft Foundry, Amazon Bedrock, Google Cloud's Agent Platform, or a signed-in Claude apps gateway session may still see requests to `api.anthropic.com`. Model requests and authentication aren't the cause, since the provider or gateway handles both in place of `api.anthropic.com`, `claude.ai`, and `platform.claude.com`. The WebFetch tool, however, keeps running its domain safety check against Anthropic's API host. To stop that call, set `skipWebFetchPreflight` to `true` in Claude Code's settings:

```json
{ "skipWebFetchPreflight": true }
```